A subscription service gives its support agent a refund function that lives in the company's own backend. The backend executes the refund as soon as the agent requests it. The developer configured approval rules for the agent and assumed that a refused refund could never reach the backend code.

In Claude Managed Agents (beta), such a function is a custom tool, and your application runs custom tools itself. Permission policies, the settings that control which tool calls can run, do cover custom tools, but the execution happens in the application's code. The application therefore has to check each call's outcome before it runs the call.

For the refund function, the handler looks at the permission outcome first and issues the refund only when the call is cleared to run. The policy also deserves a look, because in the API custom tools default to `always_allow`, under which calls run without a check.